A real estate listing generator calls Claude Sonnet 4.6 through Amazon Bedrock (bedrock-runtime) and measures each batch of property notes before sending it. The developer plans an upgrade to Claude Sonnet 5.6 and assumes the size check will carry over unchanged.

That check is token counting, the estimate of a message's input tokens made ahead of the request. On Amazon Bedrock (bedrock-runtime) it is provided through Amazon Bedrock's `CountTokens` API and covers four models only:

* Claude Opus 4.6
* Claude Opus 4.5
* Claude Sonnet 4.6
* Claude Haiku 4.5

Claude Sonnet 5.6 is outside that list, so its tokens cannot be counted on bedrock-runtime. To keep a pre-send count for the newer model on AWS, the developer can use Amazon Bedrock (a separate entry from bedrock-runtime) or Claude Platform on AWS. Both offer token counting through the Messages API for all models.